Before a big product drop, the platform administrator at a sneaker-resale marketplace needs to know how much Claude traffic each team is allowed. Her deploy script holds those ceilings as constants that someone typed in months ago, and she can't tell whether they still match what is configured.

The Rate Limits API supplies the real values. Anthropic released it on April 24, 2026 for administrators, who could use it to programmatically query the rate limits configured for their organization and for their workspaces.

She changes the script so that it queries the Rate Limits API on each run, reading the organization's limits and each workspace's limits, and deletes the typed-in constants. Because the API was released for administrators, this step belongs in her tooling rather than in each product team's application code.